When the goal is a company's "source of truth" brand guide, often a PDF or Word file, Tribe AI's Brand Voice plugin points to cloud file storage. Document queries such as "brand standards", "messaging document" and "brand guide" are paired there with folder searches for "Brand Kit", "Sales Collateral", "Marketing Assets", "Style Guide" and "Brand Guidelines". The platform on which the discover-brand skill runs these particular searches is Box.